Sending a message to `claude-opus-5-6` from Python without an API key takes three imports when the federation values are written out in code. One class reads the identity provider's signed token from a file path, a second bundles it with four IDs, and the client receives that bundle. Those classes are `IdentityTokenFile`, `WorkloadIdentityCredentials` and `Anthropic`, the explicit form of Workload Identity Federation in the Anthropic Python SDK.

```python
from anthropic import Anthropic, WorkloadIdentityCredentials, IdentityTokenFile

federated = WorkloadIdentityCredentials(
    identity_token_provider=IdentityTokenFile("/var/run/secrets/anthropic.com/token"),
    federation_rule_id="fdrl_...",
    organization_id="00000000-0000-0000-0000-000000000000",
    service_account_id="svac_...",
    workspace_id="wrkspc_...",
)
client = Anthropic(credentials=federated)

reply = client.messages.create(
    model="claude-opus-5-6",
    max_tokens=1024,
    messages=[{"role": "user", "content": "Hello, Claude"}],
)
print(next(block.text for block in reply.content if block.type == "text"))
```